**A connector that can write, used without writing**

Approving bills and marking them ready to sync are actions Ramp supports, which raises the question of whether tax preparation with Claude would trigger them. Under the instructions Anthropic wrote for this work, Ramp data such as card transactions and vendor records is read and nothing is changed. The no-write statement covers the whole skill and not just Ramp, and it appears in the connector query guide of tax-season-organizer, in the Small Business plugin.